The email-sequence skill in Anthropic's Marketing plugin ends its output with metrics to track. These are the primary conversion metric for the sequence; per-email open rate, click-through rate (CTR) and unsubscribe rate; and, at the sequence level, overall conversion rate, time to conversion and drop-off points. Claude is also told to recommend a review cadence, with this as the skill's example: "Review performance weekly for the first month, then monthly".